# How SEP-3392 classified the existing MCP extensions

SEP-3392, "Extension Lifecycle", is a Final process proposal for the Model Context Protocol (MCP), created 2026-09-25. It gave extensions the maturity stages Experimental, Beta and Stable, and showed the stage through the directory that holds the specification. Extensions that already existed were sorted into those stages when the SEP reached Final, and no repository was renamed.

| Repository | Stage at Final | Specification location |
| - | - | - |
| `ext-apps`, `ext-auth` | Stable | `specification/stable/` |
| `ext-skills`, `ext-tasks`, `ext-server-card` | Beta | `specification/beta/` |
| `experimental-ext-interceptors`, `experimental-ext-variants`, `experimental-ext-triggers-events`, `experimental-ext-tool-annotations` | Experimental | No change |

Beta and Stable each normally require an Extensions Track SEP, but none of these extensions had to file a new one. Each existing SEP counted as the SEP for the assigned stage, as SEP-2127 did for `ext-server-card`. Identifiers and wire behavior stayed the same. The older SEPs named no intended destination (Core or Stable), so the Extension Maintainers of each Beta extension record one on the extensions page, where every extension is listed with its stage.

The Stable pair came under the Stable revision rules from Final. Their already published specifications kept their content, and their next revision is keyed to the next core protocol revision.

An `experimental-ext-` repository that hosts several extensions, such as `experimental-ext-tool-annotations`, was left intact. If one of its extensions requests Beta, that extension moves to an `ext-<area>` repository and the others remain.

The SEP is preserved as a historical record of the accepted design. Later protocol changes appear in the current specification and its changelog, which are authoritative.